**I have a MacBook and a Linux box. What's the quickest way to get Anthropic's `ant` command-line tool for the Claude API on both, and how do I know it worked?**

One curl command covers macOS, Linux, and Windows Subsystem for Linux (WSL), so it will serve both of your machines:

```bash
curl -fsSL https://platform.claude.com/install/ant.sh | sh
```

On the MacBook you have a second option, Homebrew, if you prefer to manage tools that way:

```bash
brew install anthropics/tap/ant
```

Whichever route you take, check the installation on each machine by asking the CLI for its version:

```bash
ant --version
```